A greenhouse-control assistant uses Claude Opus 5.5 for seasonal planning and Claude Sonnet 5.5 for quick sensor questions. Each needs different instructions, but swapping the top-level `system` text breaks the Claude API's prefix check, which requires the conversation before a `thinking` block to stay unchanged.

Keep `system` shared, and deliver per-model instructions as an appended `role: "system"` message that says it replaces the last model's instructions. Anything else that must change mid-conversation goes the same way. In Python:

```python
messages.append({
    "role": "system",
    "content": "These instructions replace the previous model's. Answer sensor questions briefly.",
})
```

One case needs a different approach. If the route switches models inside a tool loop, Claude Sonnet 5.5 can ignore such messages. For that route, put each model's instructions, labeled by model, in the shared `system` prompt instead.